"Grow the circle" is one of the three champion behaviors in Anthropic's Claude Code champion kit, a guide for engineers who help their team adopt Claude Code. It means establishing a few lightweight habits, such as a dedicated channel or a weekly thread, that keep adoption moving once the champion is no longer actively pushing it. Building a program or owning a rollout is not the objective. The champion has done the job when people other than the champion answer the questions in the team channel.